**`claude mcp add` said "Added," so my MCP server is working, correct?**

Not necessarily. Claude Code answers that command with two lines. The first begins with `Added`:

```plaintext
Added stdio MCP server rooms with command: uvx --from mcp[cli]==2.4.0 mcp run /path/to/server.py to user config
```

The second begins with `File modified:` and shows the full path of the file that was written, which at user scope is `~/.claude.json` in your home folder. `Added` confirms only that the start command was stored. Claude Code didn't run it. If you mistyped the path, nothing tells you at this point, and the problem appears mid-session when Claude turns out not to have the tools. Run `claude mcp list` to test the connection sooner.